A lottery-odds calculator still crashes on startup, even though Claude's reply correctly named the missing colon in `primes.py`. The developer checks the file's timestamp and finds that nothing was written.

That is expected with the text editor tool: Claude requests the edit, and the application makes it and returns the result. Such a Messages API response has `stop_reason: "tool_use"` and can hold an explanatory `text` block alongside a `tool_use` block named `str_replace_based_edit_tool`. Anthropic's example with `claude-opus-5-6` includes this block after the explanation:

```json
{
  "type": "tool_use",
  "id": "toolu_01PqRsTuVwXyZAbCdEfGh",
  "name": "str_replace_based_edit_tool",
  "input": {
    "command": "str_replace",
    "path": "primes.py",
    "old_str": "    for num in range(2, limit + 1)",
    "new_str": "    for num in range(2, limit + 1):"
  }
}
```

The calculator's code must perform this replacement on the file, then report back with a `tool_result`.